On her last day at a community music school, the only person with full rights over its Claude Console organization runs an offboarding script against her own account. It stops with a 400.

In the Admin API response, `error.details.error_code` holds `cannot_remove_last_rbac_role`. That code means the request would leave the organization without an admin. The remedy is a matter of order: someone else becomes an admin first, and the removal comes second.

```
POST   /v1/organizations/users/{user_id}
DELETE /v1/organizations/users/{user_id}
```

The `POST` changes a member's role, here giving her successor the admin role. The `DELETE` then removes her own membership. Both requests manage admins, so the credential has to be one that can, such as an access token from an admin's `ant` CLI sign-in, sent from an allowlisted address if IP allowlisting is on.